**A new row in the usage report**

Reviewing the monthly Claude report, a procurement manager at a publisher spots an unfamiliar line and worries that the company is paying for an extra product.

The line, Chat and Cowork unified, belongs to the new unified Claude experience on Enterprise plans, which combines chat and Cowork in one conversation. Once a member has access, three kinds of activity are reported there instead of under Chat or Cowork: their chats, their cloud sessions, and their use of the Cowork desktop app.

Only the filing location changes. Moving usage to this line doesn't alter how it is counted or billed, much like placing the same work in a new folder. Other products keep their own lines, so the publisher's web developers still appear under Claude Code, and Claude in Chrome usage is still reported under Claude in Chrome.